No matter how long it waits, a landscaping company's deploy job cannot move crews onto the newest build of a quoting plugin. Each attempt fails with `400`.

The error body from the Plugins API, which serves Claude Enterprise organizations, carries `error.details.error_code` set to `scan_failed`. The version's content scan blocks it, and a blocked version cannot be served to members. This differs from `scan_pending` (409), where the scan still reads `processing` and a retry after it finishes is the right response.

On `scan_failed`, the job should stop retrying. One way forward is to choose another version: list the history with `GET /v1/organizations/plugins/{plugin_id}/versions`, then select the served version with `POST /v1/organizations/plugins/{plugin_id}`. The Plugins API troubleshooting guide explains what to do about the blocked version itself.